Two TLS libraries are possible behind the encrypted connections of Anthropic's Rust SDK for the Claude API, which is in beta. A plain `cargo add anthropic` leaves you with rustls. A project that prefers the system's TLS library asks for it explicitly, through an optional switch on the crate known as a Cargo feature. The switch for this purpose is `native-tls`.

```bash
cargo add anthropic --features native-tls
```